EvenUp, a startup whose AI platform serves personal injury law firms, uses Claude in its own workplace as well as inside its product. According to Anthropic's customer case study on the company, more than 200 EvenUp employees were using Claude Enterprise, Anthropic's offering for putting Claude to work across an organization. The case study also described Claude Code as spreading through EvenUp's engineering organization.